**I want an alert whenever a Claude Tag Bundle is attached, detached, or edited. What should I watch in the Activity Feed, and will an API attach also fire `ccr_agent_updated`?**

Event names call a Bundle a "proxy profile", and three events match what you want:

* `ccr_agent_proxy_profile_bound` when a Bundle is attached
* `ccr_agent_proxy_profile_unbound` when a Bundle is detached
* `ccr_agent_proxy_profile_updated` when its instructions, repositories, or plugins change

An attach made through the Claude Tag API (beta, Claude Enterprise organizations only) records `ccr_agent_proxy_profile_bound` and nothing else, so `ccr_agent_updated` won't appear for it. Changes to a Bundle's credentials and domain entries have their own event types.